A GIS developer at a land management office launches her terminal assistant in the morning and it closes immediately, printing `Couldn't load settings from Cloud gateway <address>` followed by more text. She forwards only the first few words to IT.

The rest of the message matters. When Claude Code, in early access on Claude for Government, exits this way at start or right after sign-in, it either could not reach the gateway or could not apply the settings that the gateway sent, and the remaining text says which.

If the message says to check the network connection, IT confirms that the device reaches the gateway over HTTPS on port 443, then has her start Claude Code again. If it says something else, or if the error persists after the network check, the agency contacts its Anthropic representative.